**Q: I'm on the Free plan. I always assumed skills were something you had to pay for. Am I locked out?**

You aren't locked out. Skills in Claude are available on the Free, Pro, Max, Ultra, Team, and Enterprise plans. The condition to check is code execution: skills require it to be enabled, so if they aren't working for you, look there first.

Developers have access too. Skills are available in beta for Claude Code users, and also in beta for all API users who use the code execution tool. One related feature is narrower: recording a skill, where Claude builds one from a video of your screen, isn't offered on the Free or Enterprise plans.